**Decision guide: which kind of output to ask Claude Tag for**

Claude Tag, the way to work with Claude by tagging it in workspace threads, answers in whatever form fits the task. Knowing the five forms helps you phrase a request.

| Your need | Form | What arrives |
|---|---|---|
| A direct answer | A reply | A message in the thread, like any teammate's |
| Something to attach or look at | A file or chart | An attachment in the thread, with a note on the sources behind it |
| Something the channel opens and revises | An interactive page | A page that anyone with access to the channel can open |
| Something that must not go stale | An output Claude keeps current | Any of these forms, updated in place over time |
| A change in another system | Work in a connected tool | A pull request opened, a ticket filed or a record updated, with the result posted back in the thread |

Choose an interactive page when you expect revisions. If you reply with a change, the same link updates, so teammates keep opening one address.

A digest, an index or a standing report is a good fit for the kept-current form. Claude updates it in place over time, and nobody has to ask for a refresh.

When the work should happen at a set time, such as a recap every Monday morning, put the task on a schedule. You or anyone on the team can do that just by asking. The setup happens once, and Claude runs the task on its own until someone stops it.